**Code review turned up `budget_tokens` in our Claude Opus 4.6 requests. A colleague says it's just another name for adaptive thinking. Is he right?**

No, those are two different modes. `budget_tokens` belongs to extended thinking, the manual mode from earlier Claude models in which the developer sets the thinking budget. Adaptive thinking hands that decision to the model: Claude chooses how much to think, and you steer it with the effort parameter instead of a token count. Claude Opus 4.6 offers adaptive thinking, and extended thinking is deprecated on it. Your reviewer has therefore found use of the deprecated mode. The non-deprecated route on Claude Opus 4.6 is adaptive thinking steered by effort, which defaults to `high` on the Claude API.